**What crosses the thread boundary in a multiagent session**

A multiagent session in Claude Managed Agents (beta) separates agents into threads, which are context-isolated event streams. The coordinator occupies one, and each subagent it spawns from its roster of available agents gets another. Knowing what passes between them explains most of the configuration advice.

| Item | Crosses? | Consequence |
|---|---|---|
| Container and filesystem | Shared by all agents | Files can carry inputs and outputs. |
| Coordinator's conversation | Never visible to a subagent | The task text is the entire briefing. |
| Roster entry's `name` and `description` | Read by the coordinator | These fields drive its choice of agent. |
| Web domain restrictions | Apply downward | A subagent is held to its callers' lists. |
| A `multiagent` field | Belongs to the coordinator only | An agent that has its own cannot be rostered. |

Two of these rows are writing tasks that face opposite directions. The `description` is the developer's message to the coordinator: it should name the agent's strength and the input to hand over, as in "Give it the module path, the behavior to pin down, and the test command". The delegated task is the coordinator's message to the subagent, and it has to stand alone with paths, constraints and the expected report format.

Restrictions on `web_search` and `web_fetch` accumulate. A roster agent's call is checked against its own `allowed_domains` and `blocked_domains`, against those of every agent that called it, and against the coordinator's current lists. Delegating can therefore narrow web reach but never enlarge it.

The last row fixes the session's shape at one level of delegation: a coordinator and its direct subagents.